**What `actor.groups: null` signals to an AI security server**

`actor.groups` set to `null`, or left out of the body, tells an Inference hooks AI security server that the user's groups are unknown. It makes no claim that the user has zero groups, so it must not be read as an empty list. Every request whose `actor.id` is null has this value, including a connection test and many requests from Claude Tag. A failed group lookup on Anthropic's side produces it too. Servers built for this Claude Enterprise-only feature need a default policy for the unknown case.